**Fallback credit**

Fallback credit is a Claude Platform feature for retries after a refusal, that is, after a Messages API response with `stop_reason: "refusal"`. A refused request can usually be answered by another Claude model. If you build that retry yourself, fallback credit can save you from paying the prompt-cache cost twice. Check where fallback credit works before relying on it in your own retry logic.